Priya runs internal tooling at a logistics company. Claude in one of their Slack channels uses a model she doesn't remember choosing, and she wants to learn where that choice was made.

The Anthropic Terraform provider, in public beta, answers this through the `anthropic_beta_claude_tag_slack_channel` data source, which reads a Slack channel set up for Claude Tag. With `include_inherited = true`, `settings` holds what applies in the channel, and the read-only `sources.model` names the settings level that the `model` value comes from. `sources.reply_mode` does the same for `reply_mode`. Each has six nested attributes, one per level: `default`, `slack_channel`, `slack_default`, `slack_grid_channel`, `slack_parent_channel` and `slack_workspace`.

```hcl
data "anthropic_beta_claude_tag_slack_channel" "ops" {
  find_one_by = {
    slack_workspace_id = "T0123ABCD"
    slack_channel_id   = "C0456EFGH"
  }
  include_inherited = true
}

output "model_source" {
  value = data.anthropic_beta_claude_tag_slack_channel.ops.sources.model
}
```